A team that wants Claude's thinking (its reasoning ahead of an answer) both in direct Messages API calls and in Managed Agents has three platforms that list it for both APIs. On each of them, every model is covered in either API. The three are Claude Models on Google Cloud (Anthropic managed), Claude Platform on AWS, and the Claude API, and the feature's status on all of them is stable.